The OpenShell gateway is the local service that creates sandboxes. The NVIDIA OpenShell quickstart for Claude Managed Agents checks it after installation by listing sandboxes, and a healthy fresh install prints "No sandboxes found." and exits 0.

```sh
openshell sandbox list   # "No sandboxes found." and exit 0
```

The command `openshell status` is unsuitable for this check, since it exits 0 even with no gateway configured.